Someone setting up a Claude Code self-hosted runner on Linux or macOS can paste the environment key at a terminal prompt that keeps it hidden. The prompt appears before Claude starts. Version 2.1.332, released November 25, 2026, introduced this flow, and it applies when no arguments are passed to the command `claude self-hosted-runner setup`.